Reviewing a pull request for a board-game rules assistant, a senior Ruby developer spots a keyword that ends in an underscore. He takes it for a typo and suggests removing the extra character.

The underscore is intentional. In the `anthropic` gem, the Ruby SDK for Claude Managed Agents, two names carry a trailing underscore: the keyword `system_:` and the method call `send_(`. Ruby already has `Kernel#system` and `Kernel#send`, and the SDK chose these spellings to avoid shadowing them. Both forms must be used throughout Managed Agents code written in Ruby.

The line under review, which changes an existing agent's system prompt, is correct as written:

```ruby
updated_agent = client.beta.agents.update(
  agent.id,
  version: agent.version,
  system_: "You explain board-game rules clearly."
)
```

The same `system_:` keyword sets the system prompt when an agent is first created with `client.beta.agents.create`.